**Q: How does Anthropic decide the tax on my Claude Ultra invoice? I don't remember typing in a separate tax address.**

The tax is calculated from your billing address, and on Claude Pro, Max, and Ultra plans purchased on the web that billing address is taken from your payment method's address. The address attached to your payment method is therefore the one to check when you want to understand the tax on an invoice. If it needs to change, update your billing details in Settings > Billing. The update affects future invoices only, because Anthropic can't edit or reissue an invoice that has already been issued.